Choosing between the Claude Console wizard and the Admin API does not change what gets entered when connecting AWS workloads to the Claude API: both take the same values. The setup also requires permission, in the Claude Console for the Anthropic organization, to create the resources involved. For AWS Workload Identity Federation, those resources number three: the federation issuer, the service account, and the federation rule.